While auditing laptops, an administrator finds Anthropic's official plugin marketplace on a few developers' machines and not on the rest. He never provisioned it, and all the devices received the same Claude Desktop on third-party (3P) install.

Claude Desktop isn't the origin, because it doesn't add Anthropic's marketplaces on a third-party install. Claude Code adds the official marketplace when a user first starts Claude Code in a terminal on the device, so the machines that have it likely belong to people who did that.

This matters for plugin updates, since auto-update is on by default for most of Anthropic's marketplaces. If the administrator sets `userPluginMarketplacesEnabled` to `false`, Claude Desktop hides marketplaces registered from a terminal, including the official one, and he must provision it if users need it. That key doesn't apply to Claude Code in a terminal.